**Audit your token store first**

One lost refresh token leaves a Linked billing customer unbillable, until they link again, once operator-only authentication (billing by the operator service account with no customer token) is disabled. Before making that change in the Claude Platform OAuth Beta Service, compare your store against the linked customers and make sure that none lacks a refresh token. Also verify that requests made with their access tokens succeed. The Claude Console won't do this for you, as its test covers only a default workspace, `offline_access`, and `billing:attribution`.